**Weird one: my generated token for Claude Platform on AWS died well before 12 hours were up, and the SDK didn't renew it. Is that a bug?**

Both behaviors are expected. Twelve hours is the default lifetime of a short-term API key on Claude Platform on AWS, and it is also the ceiling, but it isn't guaranteed. The lifetime is capped at whichever of these is smallest:

- the duration you requested
- the expiry of the AWS credentials used to generate the token
- 12 hours

So if your AWS credentials had two hours left, the token can't outlast those two hours.

Renewal is your job, because the SDK does not refresh short-term keys automatically. After a token expires, generate a new one and construct a new client with it.